**`Please run /login` on Google Cloud or Foundry before v2.1.273**

`Please run /login` and `Failed to authenticate` are generic Claude Code authentication messages. Before v2.1.273, Claude Code displayed one of them when Google Cloud's Agent Platform returned a 403, or when Microsoft Foundry returned a 401 or 403. That generic route can't refresh Google Cloud or Azure credentials. Later versions show provider-specific errors for the same statuses: `Google Cloud authentication failed` for the Agent Platform 403, and `Microsoft Foundry authentication failed` for the Foundry 401 or 403.